**I just want to see Claude answer once from C# before I build anything. What do I paste?**

*Package is installed, key is in my environment.*

Put this in `Program.cs`; it compiles as written with the Anthropic C# SDK:

```csharp
using System;
using Anthropic;
using Anthropic.Models.Messages;

AnthropicClient client = new();

var message = await client.Messages.Create(new MessageCreateParams
{
    Model = "claude-opus-5-6",
    MaxTokens = 1024,
    Messages = [ new UserMessageParam { Content = "Hello, Claude" } ],
});

Console.WriteLine(message);
```

This is the non-beta Messages API path: `client.Messages.Create` paired with types from `Anthropic.Models.Messages`. The request sets three things, namely the model (`claude-opus-5-6`), a `MaxTokens` of 1024, and one user message. `new()` resolves credentials from the environment, such as `ANTHROPIC_API_KEY`, and the last line prints the result.